**Claude Fable 5.1 and Claude Mythos 5.1: context, output, thinking**

Claude Fable 5.1 and Claude Mythos 5.1 had three specifications in common when they launched on September 1, 2026:

- The context window was 1M tokens by default.
- Maximum output was 128k tokens.
- Adaptive thinking was always on.

None of these three values differed between `claude-fable-5-1` and `claude-mythos-5-1`.